**Briefing: a Code with Claude session on multi-agent documentation generation**

"Designing multi-agent systems: when to split, when to sandbox, what to ship" is a Code with Claude session listed on claude.com. Its subject is a documentation product and the multi-agent system behind it. A multi-agent system is one in which several AI agents each handle part of a task instead of a single agent doing all of it.

**The product.** A user starts in one of two ways, either by connecting a GitHub repo or by pasting a URL. From that input, Claude generates a fully branded documentation site.

**The architecture.** The session's listing names three design elements:

1. Clean context windows. A context window is the text that a model has in view while it works.
2. Sandboxed agents with unix tools. A sandbox is an isolated environment in which an agent runs, and unix tools are command-line utilities.
3. A split between understanding agents and writing agents. The agents that do the understanding are not the same agents that do the writing.

Two of these elements echo the session's title. The division between understanding and writing agents is a case of splitting, and the agents equipped with unix tools are a case of sandboxing.

**The reported result.** According to the session's description, signups had doubled since the feature shipped. The wording on claude.com is "Signups doubled since shipping." This is the listing's own claim about the period after Claude-generated documentation sites became available from a repo or URL.